Resolve AI, one of the companies bundling Anthropic's claude-api skill, said that the Claude API skill helps its engineers adopt new model capabilities faster. The company explained that its team can move from model release to implementation in a single guided pass, instead of manually parsing migration guides and chasing every small API change.